**`error.details.error_code` on the Message Batch results endpoint**

`error.details.error_code` is the field in a Claude API response body that carries the specific error code for Retrieve Message Batch results (`GET /v1/messages/batches/{message_batch_id}/results`), the call that streams a batch's output as `.jsonl`. One possible value is `cmek_key_disabled`; the other two listed values are `claude_code_key_creator_not_member` and `organization_on_hold`. All three arrive with HTTP status 400. The code is nested under `error`, then `details`, then `error_code`.